**How the law-student cold-start interview begins**

The law-student plugin in Anthropic's claude-for-legal GitHub repository includes a setup skill called cold-start-interview, invoked as `/law-student:cold-start-interview`. It interviews the person who will be studying and records the answers in a practice profile, the configuration file that the plugin's other skills read.

The scripted opening states the teaching stance directly: "I'm going to help you study. Not by giving you answers — by making you work for them." Claude then tells the student that it first needs to learn how they work, and that doing so takes ten to fifteen minutes.

Study materials are requested along the way. Past outlines, old exams, graded essays and syllabi all count, as do papers the student has written. The target is ten to twenty documents across the interview, and the opening adds that more is better. A student who supplies fewer than ten gets a profile flagged `LIMITED DATA`. That flag does not disable anything. The skills keep working, but their outputs are thinner because they have less of the student's real work to pattern-match on.

Uploaded outlines receive a treatment the skill calls "templates-first." Claude is directed to read an existing outline and match its format, so the student is not asked to describe that format in words.

After the opening comes Part 0, a pair of quick questions that precede any discussion of study habits. One asks who is using the plugin, and the other asks what is connected. In the skill's words, these "shape how the plugin works, not what it can do." Claude writes the answers into the plugin config under two headings:

```
## Who's using this
## Available integrations
```